**Once Claude Security reports a vulnerability, is it just another ticket for the backlog? And do I have to close it by hand after we patch it?**

You can go straight from report to repair. From a finding in Claude Security (in beta for Enterprise plans), you move into a Claude Code session to generate a targeted fix. Suggested patches are meant for human review, so have someone check the change. Closing the finding doesn't have to be manual either: Claude compares open findings with the code that changed, and when the fix lands, it marks those findings fixed. That keeps the list of open findings in step with the work your team has actually shipped.